A regional sales director has a quarterly review coming up and no designer available. He knows what he wants to say, but the slides also have to look as though they came from his company, and he doesn't want to format them himself.

The Beautiful.ai MCP connector, the Claude marketplace connector for building and editing Beautiful.ai presentations, addresses both needs. Its listing puts it this way: "Describe what you need and get a designed deck in your workspace, on your Brand Kit." The input is a description written in the chat. The director might ask for a review covering pipeline, wins and next quarter's priorities. According to the listing, the result is a deck that is already designed, sits in his workspace and is built on his Brand Kit.